User-level and account-level apps are two kinds of Zoom app that the zoom-oauth skill in the partner-built Zoom plugin (anthropics/knowledge-work-plugins) distinguishes by who can authorize them and what they can reach. Any individual user can authorize a user-level app, and its access is scoped to that user. An account-level app has to be authorized by a user with admin permissions, and it receives account-wide access through admin scopes.